`indeterminate` and `high_risk` are `reason_code` values recorded on tool use events under the `auto` permission policy in Claude Managed Agents (beta). With an `ask` outcome, `indeterminate` means the server reached no determination and paused the call for your approval. With `deny`, `high_risk` means the server evaluated the call as high-risk. A `deny` paired with `indeterminate` means the call was denied without a determination, for instance when the organization is out of credits or at a spend limit:

```json
{"type": "auto", "evaluated_permission": {"type": "deny", "reason_code": "indeterminate"}}
```